Her usual shell exports an `ANTHROPIC_` variable and proxy settings for daily work, and the laundromat chain's agent stack was started with two `-f` options. A developer there has finished mounting the company's private certificate authority file, `ca.pem`, and set `SSL_CERT_FILE` in `.env`. One step is left.

On a Docker Compose install of self-hosted Claude Managed Agents, that step is recreating the `cma-server` container, and her usual shell is the wrong place for it. The terminal must have no `ANTHROPIC_`, `CMA_`, `SSL_CERT_`, or proxy variables set. From a clean terminal she runs this command, adding the same `-f` options, or using the same `COMPOSE_FILE` value, that started the stack:

```bash
docker compose up -d --force-recreate cma-server
```

After that she can allow the Model Context Protocol (MCP) host and apply the change.